`SYSTEM_PROMPT` in `config.py` is the careful starting prompt of the customer-support breakout in Anthropic's agent-sdk-workshop repository. Among its contents are three instructions for the support agent:

```
Look up the customer — their plan tier and history affect what you can offer
Search the knowledge base — most questions have a documented answer
If it requires account changes, refunds, or engineering work, add a note explaining your reasoning
```

Under this prompt, the agent's typical reply to ticket T-1050 explains a past-due customer's two $149 charges rather than refunding one.